Reading logs from a ski resort's lift-ticket reporting tool, a new hire finds Python that nobody on the team wrote. It calls `query_database` as if it were a local function, although the team only declared it as a tool for Claude.

That code came from Claude Opus 5.6 through programmatic tool calling, the Claude API feature that lets Claude call a developer's tools from code in a code execution container. In such code a tool is an awaited function, its input is one dict, and a JSON result string becomes rows through `json.loads`:

```python
rows = json.loads(await query_database({"sql": "<sql>"}))
```

The `sql` key matches the property in the tool's `input_schema`. At the `await`, the API pauses and hands the application a `tool_use` block, and the application's `tool_result` goes back to the running code. The feature requires the code execution tool at version `code_execution_20260120` or later.